**Q: After the judge in `/math-proof:siege` writes extra queries, how do the answers get back to it? And can it ask again in the same step?**

In the math-proof plugin's `/math-proof:siege` skill, Claude confirms that the extra query files exist and runs them as a wave of parallel workers. It then relaunches the same judge step once, with this added first paragraph, where `DIR` is the run directory:

> "Your extra queries have been answered: read DIR/extra_q*.answer.md (the index says which exist). Finish the step now; do not write further extra queries in this step."

Asking again gets nothing: if the relaunched step writes a second batch of extra files, they are left on disk unanswered.